**Q: Our quarterly deck has crept up to 150 slides (don't ask). Will Claude for M365 cope with that in PowerPoint, or am I asking for trouble?**

A 150-slide deck is in the higher-risk band, so narrow your requests and ask for large changes one step at a time. For Claude for M365 in PowerPoint, a deck under 100 slides works well, 100 to 199 slides is higher risk, and 200 or more slides is use at your own risk. Treat these bands as directional guides, since the risk rises steadily without a sharp threshold. Sessions with larger files more often end with a step that never finished, which signals an Office crash, force quit, or reload.